Every call made for an end customer must carry that customer's `uprof_` user profile ID to be attributed to it. Where the ID goes depends on the platform. Amazon Bedrock takes a top-level `user_profile_id` body field, on supporting models and endpoints only; elsewhere a 400 can come back. SDK and CLI users pass a `user_profile_id` argument in their SDK's casing, as in this Python call with a stored ID:

```python
client.messages.create(
    model="claude-opus-5-6",
    max_tokens=16000,
    messages=[{"role": "user", "content": "Summarize my order history."}],
    user_profile_id=stored_profile_id,
)
```

Raw HTTP requests to the Claude API use the `anthropic-user-profile-id` header.